Input tokens, output tokens and special tokens can each be billed at half their standard API price when the work is able to wait. A data analysis job that would cost $200 at standard prices comes to $100 under this 50 percent discount, which covers all usage. The way to get it is to submit the Messages requests asynchronously through the Message Batches API.